Removing a skill from the organization library in Claude Enterprise can't be undone. The library is where skills submitted by members are published so they can reach the whole organization. Removal permanently deletes the skill and all of its versions for everyone, and people who have it turned on lose it right away. This makes it unlike most customization posture settings, which can be reversed freely.